**Q: I typed "make me a budget" in Claude and the sheet wasn't really what I needed. How should I phrase the request?**

Two things improve the result in Claude Sheets, the beta spreadsheet built into Claude. First, say what the sheet is for and what you want to track. "Make a hiring budget by team and quarter" tells Claude the purpose and the breakdown, and "Build a campaign tracker with owners, dates, and status" names the things to follow.

Second, hand over any numbers you already have. When you give Claude your figures, the sheet is built from your own data. For a forecast, you might provide your deals and ask, "Forecast next quarter from these deals and flag what's at risk."